"Set up and pilot" is the third stage in Claude Academy's four-stage path to unified Claude, the experience that brings chat and Cowork together. In this stage the organization agrees its settings and its spend, and then it starts small. The stage sits after "Review security" and before "Roll out to everyone," so the pilot happens between the security review and the full rollout.